For classic projects, which bundle claude.ai chats, the Compliance API's Delete project endpoint has a precondition: no chats may still be attached. If any are, a Claude Enterprise organization receives HTTP 409 and the project is not deleted. The error type is `invalid_request_error`, and the message names the project and the fix.

```json
{
  "error": {
    "type": "invalid_request_error",
    "message": "The \"claude_proj_01KGp4eZNug9ri4kE35RSppq\" project cannot be deleted as it has chats attached to it. Delete or detach all chats, and try deleting the project again."
  }
}
```